**One step that needs the GCP Console**

Priya scripts everything. Her media company runs on Google Cloud, editors want Claude in Word, and she expects to finish the whole setup from a terminal without opening a browser console.

One step will not allow that. On the Vertex AI direct path of Claude for M365, the add-in authenticates through Google OAuth and calls Google Cloud Vertex AI directly, so it needs a Google OAuth client. Creating that client cannot be automated via CLI. The wizard in the `claude-for-msft-365-install` plugin therefore walks her through creating it in the GCP Console. She starts the wizard from inside Claude:

```
/claude-for-msft-365-install:setup
```

Besides guiding that manual step, the wizard enables the Vertex AI API and captures the OAuth client ID and secret for the add-in manifest. It then generates the manifest and handles Azure admin consent.